**The webhook as a wake-up signal in the Modal demo**

In the Modal demo of the `anthropics/claude-quickstarts` repository, the `session.status_run_started` webhook serves only as a wake-up signal. The handler, `modal_sandbox_webhook.py`, does not limit itself to the session that triggered a delivery. On each delivery it drains everything waiting in the self-hosted environment's work queue. As a result, a single delivery that arrives recovers any earlier deliveries that were missed.